**Isn't the Zoho CRM connector for Claude really a developer tool? I doubt our sales reps would get anything from it.**

Developers are only one of the intended audiences. The connector's listing in the Claude marketplace calls it ideal for three groups, and sales teams come first, specifically those who want faster lookups and cleaner data. The second group is sales operations teams that run bulk updates. The third is CRM admins and developers who configure modules, fields, layouts, and automation. Because the Zoho CRM connector works through plain-language conversation, a sales rep asks Claude for a record instead of navigating screens and menus to find it.